**Session Resources in the Claude API Beta**

The Claude API has a beta Sessions Resources API for managing the resources that belong to a session. It consists of five endpoints, all under the path `/v1/sessions/{session_id}/resources`, where `{session_id}` is a placeholder for the identifier of the session in question. The five operations add a resource, list resources, get a resource, update a resource and delete a resource.

Two of the five operations work on the base path itself, and the HTTP method is what separates them:

```
POST /v1/sessions/{session_id}/resources
GET  /v1/sessions/{session_id}/resources
```

The POST request is named Add Session Resource. The GET request is named List Session Resources. Neither path contains a resource identifier, so the session identifier is the only placeholder to fill in.

The type that describes a session resource is `BetaManagedAgentsSessionResource`. It is a union type, meaning that a value of the type is one of several alternatives. The definition names three:

```
BetaManagedAgentsSessionResource =
  BetaManagedAgentsGitHubRepositoryResource
  or BetaManagedAgentsFileResource
  or BetaManagedAgentsMemoryStoreResource
```

Each alternative stands for a different kind of resource. `BetaManagedAgentsGitHubRepositoryResource` represents a GitHub repository, `BetaManagedAgentsFileResource` represents a file, and `BetaManagedAgentsMemoryStoreResource` represents a memory store. A session resource in this beta API is therefore a repository on GitHub, a file or a memory store.